**Using an effort level for the current session alone**

If you want an effort level in Claude Code to hold for just the session you are in, run `/effort` without arguments, move the slider's focus to that level and press s. This works from version v2.1.257 onward. The s key triggers the action `effortSlider:thisSessionOnly`, which lives in the `EffortSlider` keybinding context, so that is the name to use when assigning the behavior to a different key.